The `https://accounts.google.com` federation issuer on Claude Platform covers every Google Cloud surface that Workload Identity Federation (WIF) uses with Google-signed tokens: Cloud Run, Compute Engine (GCE), Cloud Functions, App Engine, and Google Kubernetes Engine (GKE) with Workload Identity. WIF is the mechanism that exchanges a workload's identity token for a Claude API access token. Since one issuer spans all five environments, workloads are told apart with federation rules, which match token claims, and not by registering more issuers.